**Replace IP Allowlist: credentials in a Claude Console organization**

The beta Replace IP Allowlist endpoint of the Claude API, `POST /v1/organizations/ip_allowlist`, overwrites an organization's allowed IP ranges. In a Claude Console organization it accepts these credentials:

- an Admin API key
- an OAuth access token with the `org:admin` scope
- a personal key or service account key, provided the key isn't scoped to a workspace and its linked account has the admin role

Claude Enterprise organizations follow a different rule for credentials.